A retail analytics group reaches Claude through Google Cloud (Anthropic managed). Its cloud administrator, Mei, wants to see the organization's throughput caps using the `gcloud` credentials already on her laptop.

List Organization Rate Limits, the beta organization API call that returns an organization's Messages API rate limits, is available there through `claude.googleapis.com`. The URL names her project, uses the `global` location, and appends `/v1/organizations/rate_limits` after `claudeOrganization/invoke`:

```bash
curl https://claude.googleapis.com/v1/projects/$ANTHROPIC_GOOGLE_CLOUD_PROJECT/locations/global/claudeOrganization/invoke/v1/organizations/rate_limits \
    -H 'anthropic-version: 2026-10-21' \
    -H "Authorization: Bearer $(gcloud auth application-default print-access-token)"
```

Mei sets `ANTHROPIC_GOOGLE_CLOUD_PROJECT` to her project before running the command. The bearer token here is not the `$ANTHROPIC_API_KEY` used with `api.anthropic.com`: the shell runs `gcloud auth application-default print-access-token` and inserts the resulting access token into the `Authorization` header.